**Cleaning up unused cloud keys. Which actions on our Claude key are reversible?**

**Answer:** Disabling and revoking can be reversed; deleting can't. Suppose the key is a customer-managed key (CMEK) attached to a Claude Platform workspace. After you revoke or disable it and it stops working, Anthropic can't decrypt the data it protects. Decryption becomes possible again only when you re-enable the key or restore Anthropic's access to it. Even then, requests that failed in the meantime aren't retried, and retention periods keep running throughout. Deleting the key can't be undone, so keep it out of your cleanup. CMEK access comes through Enterprise Frontier Safeguards, which is in beta, or through Enterprise Data Controls.